# Troubleshooting: `claude purge` prints `Couldn't delete`

**Background.** The `claude purge` command in Claude Code removes the local state kept for one project: transcripts and auto memory under `~/.claude/projects/`, per-session entries in `tasks/`, `debug/` and `file-history/`, matching prompt lines in `history.jsonl`, and the project's entry in `~/.claude.json`. It shows a deletion plan and asks for confirmation first. Before v2.1.288 the command was named `claude project purge`.

**Symptom.** The output contains `Couldn't delete` and a list of items. Claude Code was unable to remove those items, so the purge is unfinished.

**Fix.**

1. Go through the listed items one at a time. For each, fix the cause of the failure or follow the instructions Claude Code shows for it.
2. After you have dealt with the items, run the same command again.

**What to type for the second run.** If your first command already named the project, repeat it unchanged. For example, a failed run of this command is retried with exactly the same line:

```bash
claude purge ~/work/my-repo --yes
```

Running `claude purge` with no path lets you choose a project from an interactive list. If that is how you started the failed purge, add the project's path when you retry:

```bash
claude purge ~/work/my-repo
```

Here `~/work/my-repo` is a placeholder for your own project's path.

**Older versions.** When the purge that failed ran on a version before v2.1.339, there is one more step. Delete by hand any path in the `Couldn't delete` list that lies inside `~/.claude/projects/`, `~/.claude/tasks/`, `~/.claude/debug/` or `~/.claude/file-history/`.